**Q: I recall that a customer tested Claude Managed Agents for Amazon Bedrock with no internet access, and that workflows waiting on a human picked up again the next day. Did I get that right?**

A: You did. A customer quoted in Anthropic's public preview announcement said: "In our evaluation, agents ran in a closed VPC with no internet access, and asynchronous business workflows with human approval resumed correctly after waiting overnight." The same customer said Claude Managed Agents for Amazon Bedrock lets it run an advanced agent platform inside the AWS controls it already relies on, such as IAM roles, VPC endpoints and endpoint policies. These are that customer's findings from its own evaluation.